Inheriting a job-board integration, a developer finds that Claude normalizes job titles and that the whole test suite was recorded while Claude gave answers with no reasoning first. A release is due this week, and nobody has time to rerun the evaluation.

Keeping thinking turned off is reasonable here. Running code that was built and tested with no thinking is a valid reason to set `thinking.type` on the Messages API to `"disabled"` or `"between_tools"`, whichever the model accepts. On Claude Haiku 5.5, at `high` effort or lower, the Python SDK argument is:

```python
thinking={"type": "disabled"}
```

The reason has an end date: it holds only until the code can be tested again. The developer should schedule that retest, since thinking off lowers quality on tasks with several steps and the setting fails on a model that always thinks, such as Claude Sonnet 5.6.